**Q: If I hook Claude up to nCino Mortgage LO MCP, it'll just run whatever I ask immediately, even the destructive stuff, won't it?**

No, destructive actions have a confirmation step. nCino Mortgage LO MCP, the Claude marketplace plugin that lets loan officers manage their nCino Mortgage pipeline from Claude, flags destructive actions so that Claude prompts for confirmation before they run. The prompt comes first, and the action follows it. The plugin's listing gives the purpose in these words: "so your compliance controls stay intact." Confirmation sits alongside two other controls that the listing describes: every action runs against the user's existing permissions, and every action is written to the audit trail.